The prompt-occurrence correction is a required step in an engagement census, the count of instruction markers in Claude transcripts that shows which instructions the model acts on. A marker, such as a narration phrase, can appear in the prompt's own wording as well as in the model's behavior. The developer subtracts the prompt's own occurrences of each marker from the raw total. Skipping the subtraction lets static prompt text masquerade as engagement by the model.